A university computing office recharges each lab for its Claude usage, model by model. When a declined request is rerun on a second model, the administrator needs figures for both runs.

With server-side fallback (Messages API, beta `server-side-fallback-2026-07-01`), `usage.iterations` has one entry per attempt, each carrying `model`, `input_tokens`, `output_tokens`, `cache_read_input_tokens` and `cache_creation_input_tokens`. Here `FALLBACK_MODEL_ID` stands for the fallback model's ID:

```json
"usage": {
  "input_tokens": 412,
  "output_tokens": 264,
  "iterations": [
    {
      "type": "message",
      "model": "claude-opus-5-5",
      "input_tokens": 535,
      "output_tokens": 0,
      "cache_read_input_tokens": 0,
      "cache_creation_input_tokens": 0
    },
    {
      "type": "fallback_message",
      "model": "FALLBACK_MODEL_ID",
      "input_tokens": 412,
      "output_tokens": 264,
      "cache_read_input_tokens": 0,
      "cache_creation_input_tokens": 0
    }
  ]
}
```

In this example the declined attempt has type `message` and 0 output tokens. The top-level counts match the `fallback_message` entry, so the first attempt's 535 input tokens appear only in the array. Each attempt is billed at its own model's prices, so the office should read per-model figures from `iterations`.